Hassan is writing the instructions for an assistant that answers warehouse staff questions from retrieved procedure pages. He wants replies that stick to those pages and begin with the answer itself. The basic prompt in the Claude Cookbook's retrieval augmented generation guide (published July 2, 2024), sent to `claude-haiku-5-5` with the Anthropic Python SDK, is a working template:

```python
prompt = f"""
You have been tasked with helping us to answer the following query:
<query>
{query}
</query>
You have access to the following documents which are meant to provide context as you answer the query:
<documents>
{context}
</documents>
Please remain faithful to the underlying context, and only deviate from it if you are 100% sure that you know the answer already.
Answer the question now, and avoid providing preamble such as 'Here is the answer', etc
"""
```

The `<query>` tags hold the question and the `<documents>` tags hold the retrieved text. The closing lines ask for faithfulness to the context, permit deviation only at 100% certainty, and rule out preamble.